`always_allow`, `always_ask` and `auto` are the values of `permission_policy`, the per-tool approval setting in Claude Managed Agents (beta). Java and PHP spell the field `permissionPolicy`, and C# and Go spell it `PermissionPolicy`. It takes over from the Claude Agent SDK's `permission_mode` and `can_use_tool` (TypeScript: `permissionMode`, `canUseTool`). A call that pauses for your approval is answered with a `user.tool_confirmation` event. Under `auto`, the server evaluates each call, and a call it evaluates as safe runs without reaching your client.